**Where exactly is the `cma-server` executable when I want to run `check-mail` on self-hosted Claude Managed Agents?**

Its location depends on the deployment. On Kubernetes it's `/usr/local/bin/cma-server`:

```bash
kubectl -n cma-server exec deployment/cma-server -- /usr/local/bin/cma-server check-mail \
  -config /etc/cma-server/config.yaml -to user@example.com
```

The names in that command can differ if your values file has `earlierNames: true`.

Docker Compose puts the architecture in the path:

```bash
docker compose exec cma-server /opt/cma-server/bin/linux_amd64/cma-server check-mail \
  -config /etc/cma-server/config.yaml -to user@example.com
```

On an Arm host, change `linux_amd64` to `linux_arm64`. Either form sends a test email to the `-to` address and reports whether the SMTP server accepted it; repeat it for every recipient.